**Worked example: what Claude Cowork can see during a policy drafting task**

Suppose a compliance lawyer wants help with policy drafting and jurisdictional comparison. Anthropic's Claude for legal adoption roadmap lists that task for compliance and regulatory teams. The other tasks on the list are regulatory filing preparation and review, audit response and gap analysis, AI governance and vendor review, and KYC/AML screening and escalation. She works in Claude Cowork, Anthropic's desktop application.

*Local drafts.* Her working copies sit in one folder on her laptop. She grants Cowork access to that folder from inside the application, and Cowork reads only files in folders granted this way. The permission is hers alone, because access is scoped per user, as with file permissions in modern macOS and Windows applications. Cowork performs no background indexing of the rest of her drive.

*Documents in the firm's system.* Earlier policies are stored in NetDocuments. Cowork connects to NetDocuments, iManage, Box, and further document management systems through Model Context Protocol (MCP) connectors. The connector authenticates as her and respects entitlements at the matter and folder level, so Cowork cannot see a matter that she cannot open.

*The link to privilege.* The roadmap's CIO FAQ relies on this same mechanism when it addresses attorney-client privilege, which it says rests on access control and data handling. Connectors honor the controls already set in the firm's document or matter management system, Anthropic does not train on customer data, and Enterprise plans support custom retention. Firms handling privileged content typically add their own policies on which matters and document types can be processed.